**Worked example: the life of one security scan allowance**

An administrator can allow a plugin version despite the verdict of its security scan. The Claude Compliance API feed (`GET /v1/compliance/activities`) reports both the allowance and its revocation as `claude_plugin_security_scan_override_updated`, and the `action` field holds `allowed`, `revoked` or `unspecified`. Consider one plugin version and two administrators, Ana and Ben.

**Step 1: Ana allows the version.** The activity has `action` set to `allowed`. Five fields pin down the target: `marketplace_id`, `plugin_id`, `plugin_version` (the version as the security scan reported it), `plugin_version_id`, and `scan_id`, the scan whose verdict Ana's decision applies to. Ana is the event's `actor`, so `allowed_by_user_id` is null. The date-time in `allowed_at` is when the allowance was recorded, and `revocation_reason` is `unspecified` because this event records an allowance.

**Step 2, first ending: Ben revokes it.** A new activity has `action` set to `revoked` and `revocation_reason` set to `admin`. Now `allowed_by_user_id` is filled in, and it names Ana, who had recorded the allowance. `allowed_at` points back to the moment of Ana's allowance rather than to Ben's revocation.

**Step 2, second ending: a newer scan completes.** When a newer completed scan replaces the one Ana allowed, or the allowed scan is no longer on record, the system revokes the allowance with the reason `superseded`. The timing is the catch. The system writes that revocation only when an administrator next allows or revokes on the version. Should Ben act on the version weeks later, the `superseded` event appears then, long after the allowance stopped applying. If no administrator ever acts on the version again, the event never appears.